The Key Config table in CLAUDE.md of the archived riv2025-long-horizon-coding-agent-demo describes the project's state as of 2026-02-26. It listed the model as `us.anthropic.claude-opus-4-6-v1`, the region as `us-east-1` and the execution role as `claude-code-agentcore-role`. Two branches appeared in it: `kb/improved-harness`, the working branch for harness code, and `agent-runtime`, the output branch for the app the agent generates.